**Q: Does `disable_parallel_tool_use` still do anything on Claude Mythos 5.2, now that forcing a tool is off the table?**

It does. In the Claude API, this `tool_choice` value still limits Claude Mythos 5.2 to at most one tool call per response:

```json
{"type": "auto", "disable_parallel_tool_use": true}
```

What's gone is the "exactly one call" combination, which paired the flag with `any` or `tool` so that a call was both required and capped. Claude Mythos 5.2 returns a 400 for those two types, along with Claude Mythos 5.1, Claude Fable 5.1 and 5.2, Claude Opus 5.5 and 5.6, and Claude Sonnet 5.5 and 5.6. With `auto` a response may contain no call, so request the tool in the prompt, verify the call, and retry when it is missing.